**Q: I've built plenty of front ends. What does Anthropic's build-dashboard skill say about re-rendering when filters change and several charts have to refresh together?**

Two of its DOM performance guidelines cover this, the DOM being the page's elements in the browser. First, the skill recommends `requestAnimationFrame` for coordinated chart updates. Second, when a filter changes, it says to avoid rebuilding the entire DOM and to update only the elements that changed.

The build-dashboard skill belongs to the data plugin in the knowledge-work-plugins repository. Its separate chart performance guidelines add a related point: filter-triggered chart updates should use `Chart.update('none')` instead of `Chart.update()`.